A developer who wants to hand Claude Code a task, shut the laptop, and have the work continue needs a session that isn't tied to that machine. The same developer may also want to see how the task is going from a phone and give new direction along the way. Claude Code cloud sessions provide both: they keep running after the laptop is closed, and any device can be used to check on them or steer them.